Before letting her team rely on an assistant for accounting exports, an engineering manager wants to know what happens between the request and the file. The `tres-report-create` skill in the TRES Finance plugin for Claude Code lays out its workflow in order:

- Step 0: clarify the report type, date range and currency.
- Step 1: trigger the export with GraphQL through the `execute` tool of the `tres-mcp` MCP server.
- Step 1b: if the report isn't in the skill's tables, derive it from the schema.
- Step 1c: verify that a report row was created by polling on its exact name.
- Step 2: poll the report query until status == DONE.
- Step 3 (optional): download and analyze the file.

Step 1c exists to catch silent failures, where the query runs but no report is created.